Code Review examines a GitHub pull request by reading. In this Claude feature for Team and Enterprise plans, a review works from the diff and the code around it, and it neither builds nor runs your code. Because Code Review uses AI and may miss bugs or security vulnerabilities, a review with no findings doesn't mean that the code is error-free or secure.